**One pipeline, two kinds of image: bar charts and wiring schematics. Do image tools pay off equally for both on Claude Sonnet 5.5?**

No, the payoff depends on the input and on effort, the setting that controls how much the model thinks. Crop, zoom and run-code tools help Claude Sonnet 5.5 read charts at every effort level, `low` and `medium` included. Technical drawings such as your schematics are different: the tools help only from `high` effort up, and they help most at `xhigh` and `max`.

If the pipeline can tell the two types apart, you can choose effort for charts on cost and quality grounds, while keeping drawings at `high` or above so the tools have an effect.